Noor is the Primary Owner of her agency's Claude Enterprise organization. She plans to try a shorter storage window for a day, see how much it would affect, and switch back if colleagues complain.

That trial would destroy data. When retention settings on a Claude Enterprise plan are modified, any chats or projects that fall outside the new period are deleted immediately upon saving. The deletion is permanent, so restoring the longer period afterward brings nothing back. If Noor moves from 90 days to 30 days, data whose last activity lies beyond 30 days goes the moment she saves. She should settle the number with her team before saving. The settings change and the deletion events are tracked automatically in audit logs.